**What a Claude Enterprise domain claim does to the original personal account**

A domain claim in Claude Enterprise deactivates a member's original personal Claude account on the claimed email domain in every case. The result is the same whether the member brings conversations and projects into a new organization account, starts fresh, or makes no choice during the 30-day migration window. The member's choice determines what the new account in the organization contains, and it has no effect on whether the old one stays active.